**Approving only the unclear calls**

A solo developer named Tomás built an agent that tidies records for a chain of bike repair shops. He doesn't want to approve every lookup by hand, but he also doesn't want a risky action to go through unexamined.

Custom tools in Claude Managed Agents, meaning tools that the developer's app runs, support the `auto` permission policy in beta as of December 9, 2026. In auto mode the server checks each tool call and reaches one of three results. A call it judges safe is allowed. A call it judges high-risk is denied. When it can't tell, it asks the developer.

Tomás sets `permission_policy` to `{"type": "auto"}` in the tool's definition. His app still runs the tool, so it first reads `evaluated_permission` on each `agent.custom_tool_use` event, then runs the call on `allow`, asks for approval on `ask`, and skips it on `deny`.